**Handling a reply with no content blocks**

While a travel-planning bot checks dozens of fares in the background, one API reply arrives with nothing in `content`. The developer wonders whether to save a blank assistant turn or shut the loop down.

An async tool loop on the Claude Messages API, which answers slow calls with a running result and sends final results later, does neither. It leaves the empty response out of `messages` and continues. In Python, the check is short:

```python
if response.content:
    messages.append({"role": "assistant", "content": response.content})
```

Since no response now follows the last results, the next results merge into that previous `user` message, and a newer result of a call replaces the older one. Merging also applies when the loop stops before it stores a response, either after an error or after a response that stopped early. Async tools require a model that supports them.